Every Friday a warehouse clerk runs a script over a folder of delivery notes, and a single damaged PDF crashes the whole run. The batch pattern in the pdf skill's reference in Anthropic's anthropics/skills repository avoids that failure. Its function `batch_process_pdfs(input_dir, operation='merge')` collects the files with `glob.glob(os.path.join(input_dir, "*.pdf"))` and wraps the work on each file in `try/except`. Success is logged with `logger.info`. Failure is logged with `logger.error` and followed by `continue`, so one bad PDF does not stop the batch. The merge loop, written with pypdf, shows the shape:

```python
pdf_files = glob.glob(os.path.join(input_dir, "*.pdf"))
writer = PdfWriter()
for pdf_file in pdf_files:
    try:
        reader = PdfReader(pdf_file)
        for page in reader.pages:
            writer.add_page(page)
        logger.info(f"Processed: {pdf_file}")
    except Exception as e:
        logger.error(f"Failed to process {pdf_file}: {e}")
        continue
```

The error message includes the file name, so the clerk can see in the log which delivery note failed.